**Claude Fable 5 as a step change, in Block's view**

Claude Fable 5 was, on its release, "a big step change in how large a problem you could take on at once," said Bradley Axen, Block's Head of AI Capabilities, in October 2026. He qualified this by saying that a lot of models had since started to close the gap and that Opus was very good too. Fable is most valuable on a big problem, in his account, with smaller models filling in many code-change details. It was the first time he could remember since Block began using LLMs for code that the answer wasn't just "use the most frontier model 100% of the time."